**Timeline: effort, limits and telemetry for everyday Claude Code users**

**Version 2.1.311**

The keyword `ultrathink` was tied to a specific effort level. In the interactive terminal, through Anthropic's API, a turn containing it runs at xhigh effort on Opus 5.5, Sonnet 5.5, Haiku 5.5 and Fable 5.1. Typing it while Claude is already working raises the remainder of that turn. Its rainbow was restricted to places where the keyword can raise effort, so a quoted `ultrathink` or one inside a file path doesn't get it.

The VS Code extension began following the editor's own telemetry setting. While that setting is off, the extension starts Claude Code sessions with `DISABLE_TELEMETRY` set. Such sessions send no usage metrics or error reports, and they fetch no feature flags.

**Version 2.1.312**

Effort became selectable for cloud routines. The model picker gained an effort level, available when you create or edit a routine that runs in the cloud. Cloud environment settings changed too: the setup script box received a Bash editor with colors, line numbers and a Copy button.

Usage limit messages were reworded. The 5-hour window, which messages had called the "session limit", became the "5-hour limit". The VS Code extension took up the same wording and began showing resets as a clock time, as in "Resets at 3:10 PM".